`cold-start-interview` and `matter-workspace` are commands found in each of four plugins in Anthropic's Claude for Legal: ip-legal, litigation-legal, privacy-legal and product-legal. The cold-start interview learns the user's practice, and matter-workspace manages matter workspaces at the practice level. Commands are invoked as `/<plugin>:<command>`, so the plugin name comes first:

```
/privacy-legal:matter-workspace
/ip-legal:cold-start-interview
```